An operations lead at an agency wants to roll out one design workflow across three client teams, each on different software. His worry is that the design plugin in Anthropic's knowledge-work-plugins repository only works with the handful of products it ships configured for.

The plugin's CONNECTORS.md calls plugins "tool-agnostic". They describe workflows in terms of categories, such as design tool, project tracker and user feedback, rather than specific products. The `.mcp.json` file pre-configures specific MCP servers, which are the connectors that link the plugin to outside tools, but any MCP server in the same category works. A team whose project tracker is absent from `.mcp.json` can therefore connect an MCP server for its own tracker, and the workflows that refer to the project tracker category apply to that tool.